Ample Computer, the website and app hosting plugin for Claude, sets up apps on its own when they are written in Node.js, Python, Go, Ruby, PHP, Java, .NET, Elixir or Rust. It does the same for static websites. Its listing says that other languages take a different route: Claude can create a server, install what the app needs and run it there.